When an API does not respond, four fields of the request object `req` are worth printing at the endpoint: `req.method`, `req.url`, `req.body` and `req.headers`. Failing database operations get three different checks, which are logging each query before it executes, checking the connection status, and confirming that data types match the schema. Both sets of advice were written for an autonomous coding agent, and they form the backend part of Step 3 in the Debugging Guide for Autonomous Development, found in anthropics/riv2025-long-horizon-coding-agent-demo (archived).